**The Zoom Meeting SDK reference skill: what it is and where it sits**

Anthropic's GitHub repository anthropics/knowledge-work-plugins contains a partner-built Zoom plugin, a Claude plugin for planning, building and debugging Zoom integrations. One of its skills, `build-zoom-meeting-sdk-app`, lives at `partner-built/zoom-plugin/skills/meeting-sdk/SKILL.md` and is invoked as `/build-zoom-meeting-sdk-app`. It is a reference skill for the Zoom Meeting SDK, which the skill describes as embedding the full Zoom meeting experience into web, mobile, desktop and headless integrations.

The skill is not designed as a starting point. It calls itself background reference for embedded Zoom meetings across web, mobile, desktop and Linux bot environments, and it says to prefer `build-zoom-meeting-app` or `build-zoom-bot` first and then route to it for platform detail. Its description names the work that it is meant for once a meeting-embed workflow has been chosen: implementing real Zoom meeting joins, platform-specific SDK behavior, auth and join flows, waiting room issues, and meeting bot patterns.

Its front matter also carries a list of trigger phrases, which can be read in three groups. Some express the wish to embed or join a meeting, such as "embed zoom meeting", "add zoom to website", "meeting sdk" and "join meeting programmatically". A second group covers automated participants, as in "meeting bot". The rest describe problems or adjustments in an integration: "join meeting failed", "joining meeting timeout", "waiting room" and "hide meeting password".